**Q: I'm new to the math-proof plugin. When /math-proof:siege has a worker check the draft proof before finalizing, what is that worker asked to look at?**

The request is in the verify query, `DIR/r3_verify.md` in the run directory, which the judge writes during the commit step and which holds the full draft proof. It asks for a step-by-step check with three parts. First, for every inequality, interchange, cited result and "it follows that", the worker must decide whether it actually follows as written. Second, the worker lists every error or gap it finds, in order of severity. Third, it says explicitly whether the main claim is proved. The report comes back as `DIR/r3_verify.answer.md`, which the judge reads in the finalize step.